**Answering a Zoom webhook within 3 seconds**

Zoom expects a 200 response to a webhook within 3 seconds, according to the RTMS (Real-Time Media Streams) bot example in the partner-built Zoom plugin for Claude, so the example acknowledges before doing any event processing. Signature verification still comes ahead of the acknowledgment: a request whose `x-zm-signature` and `x-zm-request-timestamp` headers fail validation gets a 403 with `Invalid signature`. Asynchronous handling of the event is the last step. This order is implemented in the Express route `app.post('/webhook', ...)`.

```javascript
if (!verifyWebhookSignature(req.body, signature, timestamp)) {
    return res.status(403).send('Invalid signature');
}

// 2. Respond immediately (Zoom expects 200 within 3s)
res.status(200).send();
```